**Q: Do the browser and computer use SDK toolsets come with a hosted browser or virtual desktop? And which languages have them?**

They don't come with either. The toolsets are classes whose job is to connect a tool to an environment, and you supply that environment yourself: a browser for the browser use tool (Claude navigating, reading and interacting with webpages) or a desktop for the computer use tool (Claude controlling it by screenshot, mouse and keyboard).

The classes are in the Anthropic Python and TypeScript SDKs. Plan for two pieces of work, then: provisioning the browser or desktop that Claude will operate, and using the toolset class in your Python or TypeScript code to link the tool to it.